In adaptive thinking, two decisions are made dynamically by Claude: when to think and how much. Thinking here means the internal reasoning that comes before the final text of a Claude API response. This mode is the recommended one for Claude 4.6+ models, and the Anthropic Go SDK selects it through the `OfAdaptive` variant of `Thinking`. Combined with the `effort` parameter, it gives the developer control over cost versus quality.